A beekeeping advice app answers questions about hive inspections with Claude Opus 4.7, and its solo developer wants a smaller bill without leaving the Opus family or shrinking prompts.

Claude Opus 5.6, the current Opus model, fits. Its base price is $4 per million input tokens and $20 per million output tokens, against $5 and $25 for Claude Opus 4.7. At 40 million input and 6 million output tokens, Claude Opus 4.7 costs $200 + $150 = $350. The same token counts on Claude Opus 5.6 cost $160 + $120 = $280.

Size limits don't move: each model offers a 1M-token context window and a 128K-token max output. The reliable knowledge cutoff, the date through which a model's knowledge is most extensive and reliable, advances from January 2026 to October 2026.